**Q: I assume the S&P Global Corp Dev tear sheet can't do a strategic fit write-up unless I say who the buyer is. Correct?**

Not quite. S&P Global's tear-sheet skill handles both cases in its Corporate Development (Corp Dev) tear sheet. If you have told Claude who the acquirer is, the skill has it tailor the Strategic Fit Analysis to that acquirer. If you have not, Claude is told to write the analysis generically but still analytically, and it remains a required part of the document. Either way, the skill calls for synthesis: Claude combines the relationship data from S&P Capital IQ with the business overview of the target to draw connections between them.